**Seeing which Zoom meetings a user has scheduled**

A developer who wants a list of a user's scheduled Zoom meetings can do it with one authenticated GET request. The partner-built Zoom plugin for Claude (repository anthropics/knowledge-work-plugins) shows this in its rest-api skill, in the file `meeting-lifecycle.md`. The request sends the header `Authorization: Bearer ACCESS_TOKEN`, filters with `type=scheduled`, sets `page_size=30`, and goes to the meetings path under `users/me`:

```
GET https://api.zoom.us/v2/users/me/meetings?type=scheduled&page_size=30
Authorization: Bearer ACCESS_TOKEN
```